For three days, a setup token sat in a wiki page that every contractor at a gym franchise could read. The token belongs to the Claude Enterprise MCP tunnel for the class scheduling servers. The Owner has now revoked it and wants to close the ticket.

Closing it now would be too early. For as long as a setup token is unrevoked, whoever holds it can add a certificate authority (CA) to the tunnel or revoke one. Revoking the token stops further changes by that holder, but any CA added during those three days stays active afterward. The next step is therefore to check the certificates and tokens: the engineer lists the CA fingerprints that should be on the tunnel, and the Owner compares that list with **Certificates** on the tunnel's page in claude.ai and checks each token.